**Q: My long-running Claude agent finishes its jobs fine with no context management at all. What am I losing?**

Finishing is possible when the context window is large enough, but each turn pays to process everything accumulated so far: every tool result, message and piece of reasoning. The same run on a smaller window would be cut off in the middle of the task.

A Claude Cookbook research agent (March 20, 2026) showed this. With no context management it completed, but its context climbed to 335,279 tokens along the way, and every turn carried the full pile. Compaction on the Claude API (the `compact_20260112` context edit, beta `compact-2026-01-12`) avoids that growth by replacing older turns with a model-written summary once context crosses a token trigger.